Two engineers at a comic-book scripting studio disagree over an estimate. One budgets a week for a second parser to show the lettering helper's dialogue live, and the other thinks that the parser for the main agent will do.

The second engineer is right. In Claude Managed Agents (beta, header `managed-agents-2026-04-01`), live text previews, called event deltas, work alike on the session-level stream and on a session thread stream. Both take the `event_deltas[]` query parameter with the values `agent.message` and `agent.thinking`. Both emit `event_start` and `event_delta` in the same shape. The accumulate-and-reconcile pattern is also unchanged: append each delta's text under `(event_id, index)`, then replace the preview when the buffered `agent.message` arrives.

The code is shared, but the state is not. Run one accumulator instance for each stream connection. An `agent.thinking` preview emits only `event_start`, with no deltas after it.